`COMPOSE_FILE` can come from the shell or from `.env` when you enable the egress gateway (the `cma-egress` proxy for sandbox traffic) on a Docker Compose install of self-hosted Claude Managed Agents, and the shell's value wins. Unset it in the shell so that this `.env` line applies:

```bash
COMPOSE_FILE=docker-compose.yml:docker-compose.egress.yml
```

Any further Compose file that you use belongs on that same line. Since `docker-compose.egress.yml` sets the server's other `egress` settings, `compose.config.yaml` should get no `egress` section.